# Anatomy of the attach request for EFS customer-owned storage

Attaching a bucket instructs Anthropic to put one workspace's Sealed Safety Data in storage that you own. It belongs to Enterprise Frontier Safeguards (EFS, in beta), and you repeat it for every workspace that should use your Amazon S3 bucket. In the Admin API it is a workspace update, `POST /v1/organizations/workspaces/{workspace_id}`. In Python:

```python
client = anthropic.Anthropic()

workspace = client.beta.organization.workspaces.update(
    "wrkspc_01JwQvzr7rXLA5AGx3HKfFUJ",
    inference_data_privacy={
        "safeguards_storage": {
            "type": "external",
            "external_storage_id": "estrg_01SDCCSbTxrXDpWc1phhtcfK",
        },
        "human_review": {"type": "disabled"},
    },
    betas=["efs-2026-10-01"],
)
```

| Part | Role |
| --- | --- |
| First argument | The ID of the workspace being updated. |
| `safeguards_storage` | Type `external` plus your bucket's ID. The Claude Console shows this setting as **Sealed Safety Data storage**, under the **Enterprise Frontier Safeguards** card on the workspace's **Data retention** page. |
| `human_review` | Type `disabled`. EFS requires Anthropic Human Review to be off, and an API attach doesn't turn it off by itself. Your team then reviews the workspace's Safety Cases. |
| `betas` | Carries `efs-2026-10-01`. |

Afterward, `workspace.inference_data_privacy.safeguards_storage.type` shows the saved type, which is no proof that the attach is in effect yet.

The same request has an extra consequence for a workspace on Legacy Zero Data Retention (ZDR): it moves that workspace to EFS. Should the call fail with a `message` saying that the workspace can't move to your own storage, create a workspace with the bucket already attached.

For other failures, read `error.details.error_code`. For example, `human_review_on_with_external_storage` means that Anthropic Human Review is on and `human_review` should be set to `disabled` in the same request. A failure with one of the documented attach codes changes nothing unless its `message` lists changes that were saved.

Check whose key or token you are using beforehand, because the first successful attach ties the bucket to that organization, a tie to treat as permanent.